Marguerite is a contract developer writing error handling for a client's admin tool, which updates the allowed addresses of a Claude API organization. She wonders what extra information to pull out of three refusals: changes being turned off, the organization being busy, and a stale list.

For the beta Replace IP Allowlist endpoint (`POST /v1/organizations/ip_allowlist`), each error has a `details` object with its own type:

```
ip_allowlist_changes_disabled -> BetaIPAllowlistChangesDisabledErrorDetails
ip_allowlist_busy             -> BetaIPAllowlistBusyErrorDetails
ip_allowlist_version_mismatch -> BetaIPAllowlistVersionMismatchErrorDetails
```

Each of these three objects holds only one field, `error_code`, which repeats the error's own code; for example, `BetaIPAllowlistBusyErrorDetails` contains `error_code: "ip_allowlist_busy"`. There is no range or address to extract, unlike `BetaIPAllowlistWouldLockOutErrorDetails`, which also carries `current_ip`. Marguerite's tool can branch on the code alone.